**New to detection engineering. Must I design Security posture alerts from scratch?**

*I've been handed our Claude organization's monitoring and don't know where to begin.*

You have a starting point. Anthropic publishes sample detection rules that alert on changes in an organization's Security posture. Each is a plain description plus a query, built on activities that the Compliance API Activity Feed records. They cover accepted risks, controls attested as Failed, unexpected editors, bursts of changes, and attestations that end automatically.

Two things come first. The Compliance API has to be enabled, and your security information and event management (SIEM) system has to store the Security posture activities, because the rules assume that it does and query your stored copy.